**Q: Any way to automate updating my prompts for Opus 5.6?**

Claude Code can do it through its `/claude-api` command. Give the command the target model ID, `claude-opus-5-6`, and the URL of the Claude Opus 5.6 prompting guide:

```text
/claude-api update my prompts for claude-opus-5-6 using https://platform.claude.com/docs/en/build-with-claude/prompt-engineering/prompting-claude-opus-5-6. Only fix behavior that I confirm.
```

The final sentence of that command asks Claude Code to limit its fixes to behaviors you confirm. That matches Anthropic's advice for moving from Claude Opus 5.5 to Claude Opus 5.6: keep your existing prompts and change them only where you see a behavior the guide describes.